**Dict in, JSON out: a tool as an async Python function**

To fetch budgets for a list of employees, a script needs to pass each ID to a tool, wait for the answers and decode them. The Python that `claude-sonnet-4-6` wrote in a November 2025 Claude Cookbook example did this in three steps. It passed the inputs as a dict, awaited the collected calls, and ran `json.loads` on each returned value:

```python
budget_tasks = [get_custom_budget({'user_id': emp_id}) for emp_id in exceeded_ids]
budget_results = await asyncio.gather(*budget_tasks)
budget_info = json.loads(budget_results[i])  # inside a loop over i
```

Calling a tool from Claude's code in the Code Execution environment like this is Programmatic Tool Calling (PTC) on the Claude API.